The team behind a pottery supplier's kiln-schedule assistant loads every credential into its cluster itself and wants no install-time job creating any. Its private MCP (Model Context Protocol) server still has to be reachable by Claude.

The Helm chart for MCP tunnels on Claude Platform (research preview, access by request) supports this with `setup.enabled: false`, which overrides the default of `true`. The chart calls it External mode, also known as the manual flow and labeled **Without programmatic access**. No setup component runs, so the team performs four steps:

1. Copy the tunnel token from the Claude Console.
2. Generate a CA and a server certificate, for example with `openssl`.
3. Register the CA in the Console.
4. Supply the token and certificate as secrets to the tunnel stack, meaning the proxy and cloudflared containers.